`CLAUDE_CODE_NONSTREAMING_TIMEOUT_RETRIES` is an environment variable that limits how many times Claude Code re-sends a non-streaming request after it times out. Setting it to `0` removes the re-sends, so the request fails on the first timeout. The variable requires Claude Code v2.1.285 or later and can be exported in the shell before launching `claude`.

```bash
export CLAUDE_CODE_NONSTREAMING_TIMEOUT_RETRIES="0"
claude
```